A setting in a JSON file can switch a Claude Code hook script on or off. The script first checks whether a file such as `$CLAUDE_PROJECT_DIR/.claude/plugin-config.json` exists. Only if it does, the script reads `enabled=$(jq -r '.strictMode // false' "$CONFIG_FILE")`, and any value other than "true" makes it skip with `exit 0`. Otherwise it proceeds to the hook logic. In the plugin-dev hook-development skill, this approach to temporarily active hooks is named configuration-based activation.